To guess how large a prompt is before sending it to Claude, an engineer at a publishing house divides its character count by a number she picked herself. The estimate is a home-made heuristic, and she would like the API's own count inside her Rust pipeline.

The Anthropic Rust SDK (`anthropic-sdk-rust`) has a method for counting tokens under the messages accessor. `client.messages().count_tokens(MessageCountTokensParams)` calls `POST /v1/messages/count_tokens`, and awaiting it returns a `MessageTokensCount`.

```rust
// params is a MessageCountTokensParams
client.messages().count_tokens(params).await
```

One detail matters when she wires it in: token counting has its own params type. It takes `MessageCountTokensParams`, not the `MessageCreateParams` used by `client.messages().create`, and it returns a count type instead of a `Message`.